The Claude Security plugin for Claude Code handles hard-coded credentials carefully in its output. Its JSONL file and SARIF log do not quote the source line of such a finding, since that line is the credential; file, line and symbol locate it instead. Once the files are written, an agent replaces each credential value it finds in the report, the JSONL and the SARIF log with `[REDACTED]`. This is a model's best effort, not a guarantee, so users should look over the files before sharing them. If redaction fails or reports a file it could not clean, the scan says so.